**Q: In the Claude Cookbooks `pr_review_crew` recipe, a patch gets accepted as soon as the failing test goes green, yes?**

Passing that test is required, but it is one of four conditions. In the `pr_review_crew` recipe, "Unblocking code review with the Claude Agent SDK", code checks every fix that the patcher agent writes, and a fix stands only if all of these hold:

- Its proving test, the failing test written to demonstrate the bug, passes.
- No other test breaks.
- No protected file changed.
- The patch changes something.

A patch that makes its proving test pass while breaking another test or altering a protected file therefore does not stand. Code applies these checks, and no agent decides the outcome.